**Duplicate output on screen while streaming Claude**

If users see the same text twice during a resumed stream, the display is printing output that it already rendered. The fix is to hold back those repeated deltas from the screen when their content was shown earlier, while still feeding all deltas into the block under construction. The marker to check is `replayed: true`, part of streaming with Resumable Messages on Claude Platform (beta header `resumption-2026-10-08`).